**I was surprised by how big the offline installer for Claude Desktop on 3P is. Isn't it just the regular installer with updates switched off?**

No, it contains more than the regular installer does. A standard install of Claude Desktop on third-party (3P) pulls two components from `downloads.claude.ai`: the VM workspace bundle and the Claude CLI binary. The offline installer ships with both built in, which is why it's much larger than the standard one.

The bundled components are verified against checksums compiled into the application, so sessions can start without any connection to Anthropic. Updates are a separate matter: you turn them off yourself by setting `disableAutoUpdates` to `true` when you deploy the offline installer.